**Q: I'd like Claude Code to compact the conversation sooner than it does now. And if there's a percentage knob, can I turn it up to 100 to put compaction off?**

The knob is the environment variable `CLAUDE_AUTOCOMPACT_PCT_OVERRIDE`. It takes a number from 1 to 100, the percentage of the auto-compact window at which auto-compaction triggers. Lower values compact earlier in that window. Turning it up won't delay compaction past the normal point, because higher values stop at the window's default threshold.

```bash
export CLAUDE_AUTOCOMPACT_PCT_OVERRIDE=50
claude
```

The percentage affects both main conversations and subagents. It applies only in sessions that compact before the model's context limit. One side effect to know: on native 1M models outside cloud sessions, setting this variable makes the default window 1M.